**Self-check: four scenarios on who pays under Linked billing**

In each scenario, an app's back end calls the Claude API and has customers who linked their Claude organizations through Linked billing, a beta feature of Claude Platform OAuth. The app chooses per request whether it or the customer pays. Assume that Anthropic hasn't limited the app's organization to billing customers, except in scenario 4.

**1. A translation app submits a message batch for a linked customer, and none of the requests has a `billing_policy` field. Who gets the bill?**
The app's organization, as usual. Omitting the field is one of two valid ways to send batch requests; setting `bill_to` to `self` is the other. Message Batches have no way to charge the customer.

**2. A batch holds 200 requests, and a bug marks three of them for the customer. Do the other 197 need resubmitting?**
No. The three marked requests are refused, each with an `errored` result and an `invalid_request_error`, and nobody pays for them. The other 197 run normally. Only the three need to be sent again, this time as self-paid requests.

**3. A spreadsheet assistant sends a Messages API request that uses billable code execution and bills the customer. What comes back?**
A 400. The Messages API can bill a customer, but not in combination with billable code execution features. The app has to pay for such requests itself.

**4. Anthropic has limited the organization to billing customers. Can it use the fix from scenario 1?**
No. It has to bill every model request to a linked user profile (the record in its organization that stands for a customer), and features unable to bill a customer, Message Batches among them, are unavailable to it.